A parish council clerk comes home from a two-hour evening meeting with a recording on her phone and a promise to circulate notes by Friday. She wants to know who said what without replaying the whole thing. Scriptivox, a plugin listed in the Claude marketplace, is built for this kind of job. It transcribes meetings, interviews, podcasts and videos into text with speaker labels, meaning that each passage is marked with who spoke it. That text can then be turned into minutes, show notes or subtitles, so the clerk's recording can become the minutes she owes the council. To start, she opens the Scriptivox listing in the Claude marketplace and uses its "Add to Claude" link.